`/modernize-ui5-app` is the command in the UI5 Modernization plugin that launches the full end-to-end modernization workflow across all five phases. The plugin, listed in the claude.com marketplace for SAPUI5 and OpenUI5 applications, has two stated requirements: a UI5 project with `ui5.yaml`, and a clean git working directory.

```
/modernize-ui5-app
```